**Q: Once a user says yes to sending files to one of our managed MCP servers, how long does that stick? Do they get asked again every session?**

In Claude Desktop on 3P, version 19.56994.0 or later, the approval carries across sessions unless `mcpPersistentAlwaysAllowEnabled` is `false`. Claude asks once before the first file it sends to a server and once before the first file it saves from that server's offered downloads. Such an approval lasts until one of these happens:

- The user disconnects the server.
- An administrator removes the server's entry from `managedMcpServers`.
- An administrator changes the entry's `url`.

Setting `mcpPersistentAlwaysAllowEnabled` to `false` shortens this, so that an approval lasts only for the session.